While cleaning up a real-estate listing writer, a developer finds a logging function that records two values from each Claude API response, `exception` and `truncated`. The log columns have been empty since the service changed its `anthropic-version` header, which selects the API version, from `2023-01-01` to `2023-06-01`. A colleague suspects that the response parser is broken.

The parser is fine. Claude API version `2023-06-01` removed the legacy `exception` and `truncated` values from responses, so there is nothing left to log. The developer deletes both columns and searches the codebase for any branch that depends on either value, because such a branch has lost its input. An empty `truncated` column in particular says nothing about whether a listing came out complete.

Since the header is under review anyway, the team also plans a move to `2026-10-21`, as Anthropic recommends the latest version whenever possible.